`message._request_id` and `stream.request_id` serve different calls in the Anthropic Python SDK. The first is read on the top-level object returned by `client.messages.create()`. The second is read inside a `with client.messages.stream(...) as stream` block.

```python
from anthropic import Anthropic

client = Anthropic()

with client.messages.stream(
    max_tokens=1024,
    messages=[{"role": "user", "content": "Say hello there!"}],
    model="claude-opus-5-6",
) as stream:
    print(stream.request_id)
```

Reading `_request_id` on a nested object, or on a message built from a stream, raises `AttributeError`.